`budget`, the last key in the `Weekly field digest` deployment of the Field monitor quickstart for Claude Managed Agents, sets a spending limit of $5. Its `type` is `limit`, and its `max_list_cost` object pairs a currency with an amount. Managed Agents counts a budget amount in cents, so the string `"500"` stands for five dollars and not five hundred.

```yaml
budget:
  type: limit
  max_list_cost:
    currency: USD
    amount: "500"
```